To escalate a login loop in SSO (single sign-on) that hits every Enterprise customer, a support agent could type the following line, which appears among Anthropic's own usage examples:

```
/customer-escalation SSO login loop affecting all Enterprise customers
```

An issue description comes first, and a customer name or account may be added after it or left out. The general form is `/customer-escalation <issue description> [customer name or account]`, which calls the customer-escalation skill from the customer-support plugin in anthropics/knowledge-work-plugins.